**Q: Do I need to create a new key to read members' Cowork "Global instructions" through the Compliance API?**

Your existing Compliance Access Key works, with the `read:compliance_user_data` scope. From October 15, 2026, in beta for Claude Enterprise organizations, this call returned the text each member saved as **Global instructions** in Cowork and as **Instructions for Claude** in claude.ai:

```
GET /v1/compliance/organizations/{org_uuid}/user_preferences
```

An empty result needs care. On January 5, 2027, the endpoint began withholding instructions for some members who were part of a domain claim or started moving their personal account's data into an organization. Those members appear to have no instructions, even if they save new ones later.